**First time using this. When I ask Claude for rollup suggestions in TRES Finance, how much do I need to specify up front?**

Very little. The scope step (Step 0) of the tres-rollup-rules skill, in the TRES Finance plugin for Claude Code, defaults to all wallets and all non-spam asset classes. You can narrow either one, for instance to particular wallets or to "just stablecoins". You can also offer optional clustering hints that steer how candidates are grouped, such as "focus on gas fees", "ignore staking rewards under $10" or "group ETH transfers by methodId". The skill tells Claude to keep this step light: confirm the scope briefly, then start looking for groups of repetitive transactions to consolidate.